**A nightly job submitted the wrong prompts as a batch. Is there a kill switch in the Java SDK?**

*Our scheduler sent a Claude Message Batch built from yesterday's input file. I have the batch object from `create`. Do I need to build some special request to abort it?*

You only need the batch ID. In the Claude Java SDK, `client.messages().batches().cancel(...)` takes the ID of the Message Batch (a group of Messages API requests processed asynchronously) and returns a `MessageBatch` object:

```java
import com.anthropic.models.messages.batches.MessageBatch;

MessageBatch canceled = client.messages().batches().cancel(batch.id());
```

That return type is the same class that `create` and `retrieve` give you, so `id()` and `processingStatus()` are available on it. When you read the batch's results later, any canceled request is identified through `response.result().canceled()`.